**Q: I'm wary of hooking an AI up to my Telegram bot and having it post on its own. Am I right that MakeBox's publishing component for Claude waits for my go-ahead?**

That matches how the Claude marketplace listing describes it. The component is called telegram-bot-publishing, and it is part of the MakeBox Telegram Bot MCP plugin from MakeBox AI. Its job is to set up and manage a Telegram bot through MakeBox, and the listing names four tasks: it connects the workspace, inspects the allowed destinations, prepares drafts, and publishes. The final task carries a condition, since the listing says it will "publish only after owner approval."